# Code review: a Ruby support-ticket summarizer

The change under review asks Claude Opus 5.6 to summarize support tickets with JSON outputs, the structured outputs feature configured through `output_config.format`. It uses the Claude Ruby SDK.

```ruby
client = Anthropic::Client.new

class TicketSummary < Anthropic::BaseModel
  required :customer, String
  required :product, String
  required :refund_requested, Anthropic::Boolean
end

message = client.messages.create(
  model: Anthropic::Model::CLAUDE_OPUS_5_6,
  max_tokens: 1024,
  messages: [{
    role: "user",
    content: "Summarize this ticket: Omar's desk lamp arrived broken and he wants his money back."
  }],
  output_config: { format: TicketSummary }
)

puts message.parsed_output
```

**Approved: the model class.** Extending `Anthropic::BaseModel` and passing the class as `output_config: { format: TicketSummary }` is the right pattern. The SDK builds a JSON schema from the class, transforms it, and puts a typed Ruby object in `parsed_output`.

**Blocking: the result is used unconditionally.** Nothing here looks at the stop reason, which tells why the response ended. A refusal, or reaching the 1024-token limit set in `max_tokens`, can cut the response short. Check the stop reason first, then use the summary.

**Please drop: the planned `extras` map.** The author's follow-up idea is a free-form dictionary for "anything else in the ticket." A map or dictionary type lists no keys for Claude to fill. Name each key instead, for example `required :order_number, String`.

**Worth rethinking: a second class for later turns.** The description says the same conversation will switch to a different model class once an agent replies. That changes `output_config.format`, which invalidates any prompt cache for the thread. One class covering both stages avoids the change.